**kubectl command to send a test email from self-hosted Claude Managed Agents?**

Run the `check-mail` subcommand inside the `cma-server` deployment:

```bash
kubectl -n cma-server exec deployment/cma-server -- /usr/local/bin/cma-server check-mail \
  -config /etc/cma-server/config.yaml -to user@example.com
```

Put the recipient's address where `user@example.com` stands, and repeat the command for every address that should get risk detection alerts. The output says whether your SMTP server accepted the message. On Kubernetes, the binary lives at `/usr/local/bin/cma-server`, so don't reuse the Docker Compose path. One exception applies: if your values file has `earlierNames: true`, the object and command names can differ from the ones shown here, and you need the earlier names instead.